**Old sessions appeared without anyone clicking anything**

A few minutes after opening Claude Desktop, Tomás, a grant writer, noticed conversations from his company's previous setup in the sidebar. He had already imported several of them by hand and feared duplicates, or that the originals had been moved.

He was seeing the automatic import of earlier third-party sessions in Claude Desktop on third-party (3P), the mode that uses an organization's own inference provider. Where the feature is on, it runs in the background shortly after the app starts, and the copied sessions then show up in the sidebar. It happens a single time on each computer.

Neither fear applies. The feature makes copies, so the original sessions remain where they were stored. Any session that Tomás already imported under the new configuration is skipped.